A developer who wants to see an MCP client and an MCP server cooperating in one working program can build a chatbot in which users type natural-language requests about a set of documents at a command-line prompt. The client half deals with the user and with Claude, and the server half offers tools that read and update the documents. That hands-on exercise is the CLI-based chatbot project of Claude Academy's course "Claude with Google Cloud's Vertex AI".